To find out the maximum that an organization's Claude API usage may cost in a month, open `https://platform.claude.com/spending/spend-limits` in a browser. The monthly cost ceiling shown there is called a spend limit. The address belongs to the Claude Console, where the page goes by the name Spend limits.